The Mintlify plugin for Claude includes a live documentation lookup. This feature connects Claude to Mintlify's published docs so that it can consult them in real time. It serves as a fallback: the plugin already carries built-in reference knowledge of the Mintlify platform, and the lookup is there if that knowledge is ever insufficient to complete a task.